Right of access, change notification, record retention and lot traceability are four of the quality clauses (requirements a supplier must meet to ship a part) in the Claude for Manufacturing supplier-quote-request skill. Right of access obliges the supplier to permit audits by the plant, the plant's customer and the regulator. Change notification obliges it to notify before changing process, sub-tier supplier or location. Record retention obliges it to hold records for a stated period. Lot traceability obliges it to maintain lot identity through its process, which is what makes the plant's own lot traceability possible.